`name` is a required field in `plugin.json`, the manifest file of a Claude Code plugin. Its value is a string in kebab-case, meaning lowercase words joined by hyphens, and it acts as the plugin's unique identifier. The plugin-dev plugin's manifest reference lists three uses: plugin identification in Claude Code, conflict detection with other plugins, and command namespacing, which is optional.

```json
{
  "name": "test-automation-suite"
}
```